Interleaved thinking and progress updates both sit between tool calls, but they are separate Claude features. The first is reasoning. The second consists of short notes for the person watching the agent, and those notes aren't reasoning. One response from a model that supports progress updates, such as Claude Opus 5.5, can contain interleaved thinking, progress updates, or both. On the Messages API, the beta `"updates"` value of `thinking.display` fills in the notes while the reasoning blocks stay empty.